A pizza-ordering bot handles exchanges like "Add olives" and "Make it large." Its developer saves these chats to test whether the app's history handling discards the model's reasoning, then finds no reasoning in any saved reply. He suspects his logger.

The model may be the explanation. Claude Fable 5.1 at its default effort often answers a short turn with no `thinking` block at all, so a test slice of short exchanges can hold no thinking anywhere.

This matters for preserved thinking, the Claude API check that a replayed thinking block still matches the conversation that produced it. Without blocks, a replay scores perfectly and proves nothing. For a capture made to test the app, he uses tasks that need reasoning or raises `output_config.effort`, and leaves everything else as production sends it.